Rafael runs operations software for a bike rental shop. He wants an AI app to check bike availability and also look at the staff calendar, and he fears he must write one large program that juggles both jobs and the coordination between them.

Two design principles of the Model Context Protocol (MCP), version `2026-07-28`, point to a smaller project. First, servers should be extremely easy to build: the host application takes on the complex orchestration, while a server sticks to specific, well-defined capabilities behind simple interfaces. Second, servers should be highly composable: each delivers focused functionality in isolation, and several can be combined because they share one protocol. Rafael can write a server that only handles bike availability and pair it with a separate calendar server. The host application does the orchestrating.